To estimate a Canva generation run in advance, multiply the Canva-bound rows by the candidates per row (3 by default) to get total designs. Multiplying that total by 5 approximates the API calls, and dividing it by 12 approximates the minutes needed. Four rows at the default would give 12 designs, about 60 calls and about 1 minute. The rate of roughly 12 designs per minute is the figure given for a pacing of 3 candidates per row, handled one row at a time with 30 seconds between rows. Anthropic's canva-creator skill (small-business plugin) uses this pacing in its Stage 3.